**BetaComplianceReviewReadReason**

`BetaComplianceReviewReadReason` is a type in Anthropic's beta Compliance review API that says why a review item is readable. One variant is listed for it:

```
BetaComplianceReviewReadReason = BetaComplianceReviewSafeguardsReason
```

`BetaComplianceReviewSafeguardsReason` is an object that carries a `type` field:

```
type: "safeguards_review"
```

This reason means that Anthropic flagged the item for your organization to review.